A systems analyst is reviewing an overnight run and asks how Claude knows which plant's settings and rates to use before it touches any production data.

The morning-plant-pulse skill in the Claude for Manufacturing plugin starts by finding the plant setup. It tells Claude to run this command from the task's own folder and never to `cd` into the plugin:

```
python3 -I <this skill's folder>/../../shared/scripts/plant_setup.py find
```

Claude then does the `setup_page_first` step, reads the profile at `profile_path`, and reads any rate at `rates_path`. Those same two paths can later be passed to the skill's compute engine through its optional `--profile` and `--rates` arguments. The analyst should expect this lookup to come first, ahead of joining exports, computing the report and publishing the dashboard.